**Tool search and the advisor tool: widest and narrowest reach**

Tool search and the advisor tool sit at opposite ends of Claude's five server-side tools, the others being web search, web fetch and code execution. Tool search alone is generally available on every platform: the Claude API, Claude Platform on AWS, Amazon Bedrock, Vertex AI and Microsoft Foundry. On Bedrock's `bedrock-runtime` endpoint it works through the InvokeModel API and not through Converse. The advisor tool is a beta that only the Claude API and Claude Platform on AWS offer.